`project_ids[]` is a filter on the Compliance API's remote session list that returns the sessions of the projects named in it. It accepts only IDs of projects from the new projects experience, and those IDs start with `chan_`. The filter arrived on November 30, 2026, when the Compliance API began covering that experience, in beta for Claude Enterprise organizations. From that release, the project endpoints returned these projects with `is_coordinated` set to `true`, and the remote session endpoints returned their sessions.